An incision, an injection, a scope, a repair or a manipulation is enough to make a service count as a procedure or surgery when Claude abstracts billable services from an encounter. Claude is told to take these items from the procedure note rather than from the plan. That definition and that instruction belong to `procedure-coding`, the skill in Anthropic's anthropics/healthcare repository that assigns CPT and HCPCS Level II codes from clinical documentation.